Choosing to make a Claude-powered app cheaper or faster through eval hill-climbing overrides any earlier decision about which columns to display. Even when neither cost nor latency was selected for display while the eval was being built, the targeted one has to be included once it is the goal. The place to list it is `perf_fields` in the state file `_state.json`: `cost_usd` when cutting cost, `latency_s` when cutting latency.